**Q: If I pin a Google Cloud rule to one channel's Claude Tag subject, only that channel can use it, even if the channel is shared across our Enterprise Grid. Correct?**

Not for a shared public channel. Once a public Slack channel is shared inside your Enterprise Grid, other Claude Tag sessions can use its agent ID, for example sessions in other public channels shared the same way. The agent ID is the last part of the token's subject, so a Google Cloud rule pinned to that subject accepts tokens from all of those sessions.

That applies to an attribute condition such as `assertion.sub == "<full subject>"` as well as to IAM grants and VPC Service Controls rules naming the agent. Sharing a channel can also change its agent ID, so recheck those rules afterward.